**Q: Our community has lost faith in our moderation and calls it arbitrary and opaque. Would moving to Claude help with either complaint?**

It speaks to both. On arbitrariness, Claude's reasoning capabilities let it interpret complex moderation guidelines and apply them uniformly. That consistency helps ensure fair treatment of all content and lowers the risk of the inconsistent or biased decisions that undermine user trust.

On opacity, Claude can generate detailed, coherent justifications for its moderation decisions, which you can give to users or to regulators who want clear explanations. Such transparency is important for building trust and for accountability in content moderation. Uniform application reduces the risk of uneven rulings; it should not be presented to your community as eliminating it.